Can the Claude Code Analytics API feed a live, real-time view of Claude Code activity? No. Its output consists solely of metrics aggregated by day, with each request covering the single UTC day given in `starting_at`. Organizations that want real-time monitoring of Claude Code should consider the OpenTelemetry integration, which is documented at https://code.claude.com/docs/en/monitoring-usage.